# Amazon Bedrock's APIs and mid-conversation features of Claude

Knowing that Amazon Bedrock supports a Claude feature is often not enough, because the answer can change with the API that carries the request. Four features illustrate this.

Mid-conversation system messages, which are system messages added partway through a conversation, are generally available on Bedrock. The feature covers Claude Opus 5, 5.6, 5.5 and 4.8, Fable 5, 5.1 and 5.2, Mythos 5, 5.1 and 5.2, Sonnet 5.6 and 5.5, and Haiku 5.5, but never Claude Sonnet 5. The InvokeModel API shortens that list by leaving out ARN-versioned models and older Mythos models. The Converse API accepts none.

Mid-conversation tool changes are a beta on the same models. Changes by reference use `mid-conversation-tool-changes-2026-07-01`, but Anthropic's docs rule out the InvokeModel API, and they list neither Claude Fable 5.2 nor Mythos 5.2 on Bedrock for this feature. The other beta, `inline-tools-2026-09-15`, is not listed for Bedrock.

Per-message `effort`, a beta set through `output_config` on a system message, has two model lists:

- **Claude in Amazon Bedrock:** Claude Fable 5.1, Mythos 5.1 and Opus 5.5.
- **InvokeModel API:** Claude Opus 5.6, Sonnet 5.6, Fable 5.2, Mythos 5.2, Fable 5.1 and Opus 5.5.

On InvokeModel the beta value belongs in the request body:

```json
{
  "anthropic_beta": ["mid-conversation-output-config-2026-07-01"]
}
```

Thinking block-binding controls (`thinking.block_binding` plus `input_transformations`) work on both routes, with beta `thinking-binding-controls-2026-08-01`. Only the location of the value differs: Claude in Amazon Bedrock reads it from the `anthropic-beta` header, whereas InvokeModel reads the `anthropic_beta` body field.